A particular workspace or channel can follow a different result-review rule for Claude Tag than the rest of the organization. Owners choose the rule organization-wide on the organization-level agent, yet a value saved earlier on that workspace's or channel's own agent may remain in force there. The rule decides whether members review results before Claude posts them in tasks that use their personal connectors, and only the Enterprise plan applies it. In `ccr_agent_created` events from the Claude API's GET `/v1/compliance/activities`, it is reported as `delegation_result_policy`.